# Checklist: can sticky routing serve this request?

After a refusal moves a conversation to a fallback model, sticky routing can send the following requests straight to that model. It belongs to server-side fallback, in beta (`server-side-fallback-2026-07-01`) on the Claude API and on Claude Models on Google Cloud (Anthropic managed), for models that include `claude-opus-5-6` and `claude-sonnet-5-6`. Go through these checks in order. A single "no" rules it out.

1. **Does the request set `fallbacks`?** Only such requests are routed.
2. **Is the opening identical?** `system`, `tools` and the starting messages must be the same as before. Adding a tool definition changes the opening.
3. **Is the requested model unchanged?** The request must name the same model as earlier.
4. **Is it the same workspace?** The routing doesn't cross workspaces.
5. **Is it recent enough?** The window is about 1 hour from the latest request that sticky routing served.
6. **Is the request outside a message thread?** Continuing a thread neither creates the routing nor benefits from it.
7. **Can the API record the route?** The record is a hash of the conversation's start and the model's ID, with no content in it. Zero data retention (ZDR) and customer-managed encryption keys each mean that nothing is recorded, which leaves those requests without sticky routing.

Seven "yes" answers make the routing possible but not certain, since it is best effort and the requested model may still run.

To confirm the outcome, look for a `fallback_message` entry in `usage.iterations` with no entry for the requested model and no `fallback` block. On a stream, `message_start` carries the fallback model's name, because routing is settled before the stream opens.